Among the capabilities of the Neon connector for Claude, its marketplace listing names two kinds of setup work. It can create copy-on-write branches, which the listing describes as being for isolated work. It can also provision Auth and the Data API. Both are requested from Claude with natural language commands, and the connector's tools include `create_branch` and `configure_neon_auth`.